**Empty `thinking` blocks between tool calls**

A client inspects Claude Fable 5.1 responses during an agent run and finds `thinking` blocks with nothing inside. The model's short progress notes belong in those blocks, but the default display value, `"omitted"`, withholds them, so users may never see them. Choosing `"summarized"` delivers the notes alongside summarized reasoning. Choosing `"updates"`, a beta option enabled by the header below, lets the interface show every non-empty block as a status line.

```text
thinking-display-updates-2026-08-18
```

The setting that takes these values is `thinking.display`.